"SDK Architecture Pattern" is a Windows Video SDK concept guide in the partner-built Zoom plugin, which lives in the GitHub repository anthropics/knowledge-work-plugins. It describes one universal 3-step pattern behind every Zoom Video SDK feature. First, get a singleton: the SDK, a helper, the session or a user. Second, implement the delegate, `IZoomVideoSDKDelegate`, which receives event callbacks. Third, subscribe and use, meaning call methods and receive events. The guide states: "Once you understand this pattern, you can implement ANY feature."